**Jitter and the Jitter connector for Claude**

Jitter is a motion design platform. Its listing in the Claude marketplace describes it as the tool that creative, brand and marketing teams use to produce social content, ad campaigns, product videos, animated graphics and UI animations at scale. The same listing presents a connector, an integration that brings Claude into a person's Jitter files, under the line "Turn your ideas and context into on-brand motion videos, fully editable in Jitter."

The path the listing describes begins with a prompt and arrives at a real, editable animation. The user then polishes that animation in Jitter's timeline and exports it.

Three abilities make up Claude's part of the work. First, Claude can create new Jitter files and animations from a user's ideas and briefs. Second, it can work on material that already exists by browsing, inspecting and editing files and animations. Third, it can capture screenshots of artboards or layers, the parts of a Jitter design, so that results can be previewed.

The form of the output shapes the rest of the workflow. According to the listing, everything Claude creates through the connector is a fully editable Jitter file. A marketing team that asks Claude for an animated product announcement therefore receives a file it can open in Jitter, where it refines the design, previews it and exports the content.